The data-visualization skill in Anthropic's Data Analyst plugin gives Claude three instructions for making charts accessible to screen readers. The first is to include alt text that describes the chart's key finding. The second is to provide a data table as an alternative alongside the visualization. The third is to use semantic titles and labels.